Near the end of a long screenwriting session, the history that a script-feedback app resends to Claude Haiku 5.5 passes 100,000 tokens. The app's billing code responds by recalculating the entire session at the higher rate, which overcharges the writer.

Claude Haiku 5.5 does charge higher prices for a request whose prompt is over 100,000 tokens, but each request is priced on its own. If requests 1 through 40 stayed within the threshold and request 41 exceeded it, request 41 pays the higher prices and the first 40 keep the prices they were billed at.

The billing code should pick a price set per request, using that request's prompt length. That length counts all input tokens, including cache reads and cache writes, so a request over the threshold pays the higher prices even when part of its prompt is a cache hit.